**Built-in feature-flag defaults in Claude Code**

Feature-flag defaults are built into each installed version of Claude Code. They apply to sessions that don't fetch feature flags from Anthropic, such as sessions on a cloud provider or sessions with telemetry turned off. If a release changes one of these defaults, developers running those sessions get the new behavior as soon as they upgrade, and no error signals it. Administrators of an LLM gateway deployment, where requests pass through the organization's own service to a model provider, should account for this when planning upgrades.